Rafael is writing a support agent for a bike-rental company. He wants to choose which Claude model answers, and he wants the agent to reach the company's booking system, which a colleague has already wrapped as a Model Context Protocol (MCP) server.

Both choices are fields on the `Options` object that the TypeScript Agent SDK's `query()` function accepts. `model` is a string holding either a Claude model alias or a full model name. Left out, it falls back to the CLI's default. `mcpServers` is a record that maps names to `McpServerConfig` objects, and it defaults to `{}`.

```typescript
import { query } from "@anthropic-ai/claude-agent-sdk";

for await (const message of query({
  prompt: "Is a cargo bike free on Saturday?",
  options: {
    model: chosenModel,
    mcpServers: { bookings: bookingsServer },
  },
})) {
  console.log(message);
}
```

In this code `chosenModel` is Rafael's alias or model name, `bookings` is the name he gives the server, and `bookingsServer` is its `McpServerConfig`.